**Spotting a `Grep` search that ended early (TypeScript Agent SDK)**

Not every `Grep` search runs to completion, and one that stops early may omit files or lines that would have matched. With Claude Code v2.1.317 or later, an application on the TypeScript Agent SDK can check for this before treating a result as exhaustive. The signal is `timedOut` set to `true` on `GrepOutput`.

```typescript
function warnIfPartial(output: { timedOut?: boolean }) {
  if (output.timedOut === true) {
    console.log("Search stopped early; results may be incomplete.");
  }
}
```